If a Contributor to Anthropic's k12-teacher-skills project personally knows of a third-party license or other restriction tied to any part of their Contributions, such as a related patent or trademark, they represent that their submission gives its complete details. They also represent that every Contribution is their own original creation, while work submitted on behalf of others follows section 7. Both representations come from section 5 of the project's Individual Contributor License Agreement, version 2.2.